A farming advice service answers text questions in Spanish, Swahili and Yoruba. The budget is tight, farmers expect quick replies, and the developer has to settle on a Claude model.

Every Claude model supports multiple languages, so the decision is a comparison of model tiers that balances multilingual quality against cost and latency. Anthropic's Models overview is the place to compare them.

Zero-shot Global-MMLU scores, from a 42-language extension of the MMLU test set, show how each language holds up within a model. Each score is a percentage of that model's own English score, measured with adaptive thinking at `max` effort. Claude Haiku 5.5 reaches 98.1% in Spanish, 94.0% in Swahili and 87.0% in Yoruba. Claude Opus 5.6 reaches 99.6%, 98.4% and 97.2%. These figures compare languages within a model and are not for ranking models, so the developer should test candidates on the service's own three languages.